Posting to the ledger, changing a document that is already posted, deleting anything and sending an email are all things Claude has no tool for when it works through the Taokeh connector. Taokeh, accounting software for Malaysian small businesses, states this in its Claude marketplace listing. A draft that Claude files gets posted only when someone in the company approves it inside Taokeh.